Hard requests get the reasoning they need and routine ones stay fast when Claude sizes its own thinking, and the developer supplies no token count for it. That is how adaptive thinking works in the Claude Messages API, where it is selected with `thinking` set to `{"type": "adaptive"}`. Code written around a fixed budget moves over by following the extended thinking migration guide. The field that has no place in an adaptive request is `budget_tokens`.